**Turning a plain-English question into a database query**

A developer who wants people to ask a database questions in ordinary language can have Claude write the SQL. The approach is to place the database schema, which lists the table's columns and their types, in the prompt as context alongside the question, take the query that comes back, and execute it. A worked Python version of this pattern, using a SQLite test database and the `claude-opus-5-5` model, appears in the Claude Cookbook under the title "How to make SQL queries with Claude", published March 3, 2024.